When customers do defensive security work with a tool an organization built on Claude, yet have no way to give the model direction and no view of its raw output, that tool fits a specific category in Anthropic's Cyber Verification Program (CVP). The customer interacts with what the organization built while the model's instructions and unprocessed responses stay out of reach. CVP calls this kind of offering a constrained product.